**Q: Claude Code cost, split by user. Which parameters? And can I flip it to per key?**

Use the cost endpoint of the Usage and Cost Analytics API, which is in beta. Filter the product to Claude Code and group by `actor` to get cost per user:

```text
products[]=claude_code&group_by[]=actor
```

For cost per API key, keep the product filter and put `api_key_id` in place of `actor`:

```text
products[]=claude_code&group_by[]=api_key_id
```

These parameters go to the Analytics API, not to the legacy `/v1/organizations/cost_report` endpoint, which groups costs by workspace or description. The Usage and Cost Analytics API is also the one to choose for new integrations.